A department head has five minutes in a staff meeting to explain how experienced users decide whether to trust Claude's output. She can build the talk on the three patterns in Anthropic's Education Report "How people check Claude's work," which interviewed 129 Claude Academy participants about discernment, meaning the accuracy and relevance of AI's outputs.

First, checking Claude's work usually meant validating it against something outside the conversation, such as sources, documents, tests, other people, or another AI. Second, the biggest barrier to discernment was a lack of domain expertise, not time pressure. Third, errors caught too late often prompted people to adopt creative new checking habits.

She should add that most participants had used Claude daily for six months or longer, and that the report makes no prevalence claims beyond that sample.